**The Linked billing approval page**

The approval page at `auth.claude.com` is where a customer authorizes your app for Linked billing, a beta feature of Claude Platform OAuth. The customer signs in to Claude if needed, selects the organization to link, and approves. Only the organizations of the signed-in Claude account are offered. The organization that the customer selects is the one that pays for the Claude API requests that you bill to that customer.